Whole spreadsheets and images are what a developer at a landscape design firm on Claude Enterprise needs for a project archive, along with the configuration each organization was running. He hoped to collect everything from the server that already checks the firm's prompts on their way to Claude.

That server is connected through inference hooks, which hand each governed prompt to an organization's AI security server before inference so it can deny the prompt in real time. Their job is the inline decision.

The Compliance API returns richer data than inference hooks do, including organization settings and full non-text files. It works after the fact, which suits an archive. Its chat, file, and project endpoints return claude.ai content for Claude Enterprise, and it exposes the effective settings in force for each organization. These endpoints require a Compliance Access Key with the relevant scope.